**`getAllUser()` and the participants list in the Zoom plugin's Vue 3 example**

`client.getAllUser()` supplies the contents of the reactive `participants` ref in the Zoom plugin's Vue 3 Video SDK example. A function named `updateParticipants` calls it whenever the client emits `user-added`, `user-removed` or `user-updated`. The template then renders each entry keyed by `userId`, showing `displayName` and turning `bVideoOn` into Video On or Video Off.

```typescript
zmClient.on('user-added', updateParticipants);
zmClient.on('user-removed', updateParticipants);
zmClient.on('user-updated', updateParticipants);

const updateParticipants = () => {
  if (client.value) {
    participants.value = client.value.getAllUser();
  }
};
```

```vue
<div v-for="p in participants" :key="p.userId">
  {{ p.displayName }} - {{ p.bVideoOn ? 'Video On' : 'Video Off' }}
</div>
```